A team building on the Claude API, Claude Platform on AWS, or Claude Models on Google Cloud (Anthropic managed) can limit the sites that `web_search` and `web_fetch` reach from either the Messages API or Managed Agents. Model choice does not narrow this, because all models are covered either way. Status is the difference: Available for the Messages API, Beta for Managed Agents. The feature that does the limiting is web domain restrictions.